A recipe assistant sends a warm-up call at boot, and the usage figures show a cache write. The first real cook still waits as long as before. The developer had attached the cache marker to the dummy user message.

In a prompt cache pre-warm on the Claude API (a `max_tokens: 0` request), `cache_control` belongs on the last block shared with the real request: the system prompt or the tool definitions. It does not belong on the placeholder user message. Top-level automatic caching is also wrong here, since it would key the cache to the placeholder. Caching matches exact prefixes, and real requests carry a cook's question where the placeholder was. The corrected fields are:

```json
"system": [
  {"type": "text", "text": "<recipe assistant instructions>", "cache_control": {"type": "ephemeral"}}
],
"messages": [{"role": "user", "content": "warmup"}]
```